Claude artifact invites became easier to accept on December 10, 2026, according to the Claude changelog. An artifact invite is an invitation, sent to an email address, to an item in Claude's Artifacts feature. Since that date, a person can accept such an invite with their existing Claude account, even when it went to an address they don't use with Claude. The change covers invites to artifacts whose owner is on a Pro, Max, or Ultra plan, and company domain restrictions still apply.